**Reaching instructions that come from an MCP server in Claude Code**

Priya maintains a payments service, and her team runs an MCP server, a program that connects Claude Code to outside tools through the Model Context Protocol. The team's release procedure is kept as a skill on that server, yet she has been pasting it into the prompt by hand.

Claude Code 2.1.332 (November 25, 2026) added skills from MCP servers as a beta feature. Such a skill shows in the `/` menu as `server:skill`, with the server's name before the colon and the skill's name after it. For a server called `payments` that offers a skill called `release`, Priya types `/` and looks for `payments:release`. Her other skills keep the names they already had. If she doubts that her installation is recent enough, `claude --version` prints the installed version.